The /chronology skill in the litigation-legal plugin of Anthropic's anthropics/claude-for-legal repository does not decide privilege status for the user. Its Step 0 gate forces a choice of privilege posture, recorded in the chronology header as `A-cleared`, `B-mixed` or `C-aborted`. The per-entry `priv` flag captures a first-pass classification only. Actual privilege determinations are counsel's call, as indicated by the `[SME VERIFY]` flags, which mark places where counsel's judgment is needed.